**Q: Is RPA banned outright in Claude for Manufacturing's custom-connector skill?**

No. It is recommended against, but a narrow exception exists. In Anthropic's Claude for Manufacturing plugin, the `custom-connector` skill uses a seven-tier access ladder for connecting plant systems, and RPA (screen-level automation) is Tier 6. The skill tells Claude to reach for it only when two conditions both hold: the customer explicitly accepts that it is fragile, and the customer confirms that it is permitted under their agreement with the vendor. Meeting those conditions does not remove the warning. Claude is still instructed to say plainly that the automation will break, and that it will break without a useful error.